**Validating API responses instead of returning `any`**

Handing back an API result untouched as `Promise<any>` gives no type safety:

```typescript
async function getUser(id: string): Promise<any> {
  return await apiCall(`/users/${id}`);  // No type safety
}
```

The remedy is to describe the data with a Zod schema built by `z.object`, obtain the type through `type User = z.infer<typeof UserSchema>`, declare the function as returning `Promise<User>`, and end it with `return UserSchema.parse(data)` so the response is validated at runtime. Anthropic's Node/TypeScript MCP Server Implementation Guide, part of the mcp-builder skill and limited to projects already using v1 of `@modelcontextprotocol/sdk`, presents this good and bad pair.